When a Claude user disputes a suspension or termination, the reason their account was disabled can be investigated further. The user starts this by completing the appeal form, which is reachable only after logging in at claude.ai with the banned account. The group at Anthropic that receives these appeals and can carry out the investigation is the Safeguards team.